`otelHeadersHelper` is a key in Claude Code's `.claude/settings.json` that names your own script for generating OpenTelemetry export headers. Its value is either the absolute path of an executable file or a shell command line with arguments. On Windows, a path containing spaces must be quoted inside the JSON value. The generated headers apply only to the `http/protobuf` and `http/json` protocols, not `grpc`.

```json
{
  "otelHeadersHelper": "/path/to/generate-otel-headers.sh"
}
```